A clinic's claims clerk copies procedure codes into billing software all day. Explanations, headings and repeated entries slow her down, and she asks what Claude's answer will look like after it codes an emergency visit.

Step 3, "Output," of the procedure-coding skill in Anthropic's anthropics/healthcare repository sets the format: "After tool calls, output only the codes that belong on the claim, one per line, no other text. List each code once."

The clerk should therefore receive a bare list once the lookups are done. It can hold CPT codes (five digits, or four digits plus F) and HCPCS Level II codes (one letter plus four digits), with no duplicates. One other instruction can add wording: Step 2 says that when no CPT lookup connector is available, Claude states that its proposed CPT codes are pending verification against the user's licensed CPT reference.